**Using `/healthz` to check inbound access to runners**

`/healthz` is an endpoint on a Claude Code self-hosted runner that can be used to test who may connect to the runner. The check belongs to the setup of the self-hosted Agent Proxy, which is in public beta, and has two steps in order. First, confirm that a running runner's `/healthz` answers on loopback. Second, send a request to it from a machine or pod that the setup's network table of allowed paths doesn't permit, and confirm that this request fails.